An agent's `name` and `description` act as its listing on a roster, the set of agents a coordinator can delegate to in a Claude Managed Agents multiagent session (beta). The coordinator picks whom to spawn from these two fields, so they are written for it to read: what the agent is good at, and what to hand it. With the Python SDK:

```python
extractor = client.beta.agents.create(
    name="Document extractor",
    description="Extracts fields from one input document into one JSON file. Give it the input path, the output path, and the fields to extract.",
    model="claude-sonnet-5-6",
    system="Extract the requested fields and report the path of the file you wrote.",
)
```